**Q: Which operators work for text and date terms in a Drive `q` search? I need an exact phrase plus a modified-after cutoff.**

They differ by term, as the Google Drive API v3 reference in the google-drive-api skill (anthropics/claude-tag-plugins) lists them. `name` and `mimeType` accept `contains`, `=` and `!=`. `fullText` accepts only `contains`, and an exact phrase is written with double quotes inside the single-quoted literal. The three time terms, `modifiedTime`, `createdTime` and `viewedByMeTime`, all accept `<=`, `<`, `=`, `!=`, `>` and `>=`. Joining your two conditions with `and` gives this value for the `q` param of `files.list`:

```
fullText contains '"exact phrase"' and modifiedTime > '2024-01-01T12:00:00'
```